# Worked example: end-customer ZDR across two Amazon Bedrock accounts

A software company serves Claude through Amazon Bedrock from two AWS accounts, A and B. It runs its customers' requests on Claude models that require data retention, which is the situation in which a company offers zero data retention (ZDR) to eligible customers ("end customers"). On Amazon Bedrock, ZDR applies to a whole AWS account, so the company handles A and B one at a time.

**Terms.** The company earlier accepted the same version of the terms that Anthropic's Verification Portal now shows, so no new acceptance is required.

**Current state.** AWS might have turned on ZDR for some accounts, so the company asks its Anthropic account team. The answer: A has ZDR, and B doesn't.

**Account A.** No opt-in is needed. The company checks which end customers are eligible, moves all other traffic to an account without ZDR, and then checks the models and sets the retention mode.

**Account B.** This account is already linked in the Verification Portal. If the company wants ZDR on it, the work still starts with requesting access in AWS.

**A variation.** Suppose Anthropic had told the company that its end customers apply to Anthropic directly. The company would then not judge eligibility itself. It would send every end customer an enrollment link and check for approval, because eligibility begins only once Anthropic approves.

**Timing.** The company finishes setup before offering any end customer ZDR on these models. Had Anthropic given it a later date for a specific model, the steps for that model would be due by then, though accepting the terms might be required earlier.